To size its requests, a museum's audio-guide app flattens everything into one long string: the guide's standing instructions, the visitor's question and the text of an exhibit brochure. Photos of the exhibits get ignored, because the developer sees no way to measure them.

Flattening is unnecessary on the Claude API. The token counting endpoint, `messages/count_tokens`, accepts the same structured inputs used to create a message, including system prompts, tools, images and PDFs. The app sends the request in its real shape, and the response holds the total number of input tokens:

```json
{ "input_tokens": 14 }
```

One condition matters here. Photos and PDF brochures must be sent as base64. An `image` or `document` block with a `url` or `file` source makes this endpoint return an `invalid_request_error`, although the Messages API accepts those sources.